**Do I have to migrate to BetaMessageNewParams for these tool features?**

Our Go service calls Claude through `client.Messages.New`. I want programmatic tool calling and input examples, and a teammate says that means rewriting everything against the beta types. Is he right?

**Answer:** No rewrite is needed. In the Anthropic Go SDK, both features are ordinary fields on `anthropic.ToolParam`: `AllowedCallers` for programmatic tool calling (naming the code execution tool as a caller of your tool) and `InputExamples` for sample inputs. Neither uses the beta namespace or a beta header, so your `anthropic.MessageNewParams` requests stay as they are. If a tool sets `AllowedCallers`, declare `CodeExecutionTool20260120Param` next to it in `Tools`.

```go
AllowedCallers: []string{"code_execution_20260120"},
InputExamples:  []map[string]any{{"order_id": "A-1001"}},
```